Latest version or a specific one? Agents in Claude Managed Agents (beta) are versioned, so each new session (an agent instance in an environment) ends up on some version. For the latest, a Python developer writes `agent=agent.id`, a bare string. For an exact version, the value becomes an object: `pinned_session = client.beta.sessions.create(agent={"type": "agent", "id": agent.id, "version": 1}, environment_id=environment.id)`. Both choices go through the same `agent` parameter, and its form decides the result. Expect to modify most such samples on Amazon Bedrock.